**Test plan: a file round trip through Claude Managed Agents (TypeScript, beta)**

*Goal.* Confirm that an uploaded file reaches a cloud session and that the agent's output comes back through the Files API.

*Setup.* Upload a fixture, then pass the returned `id` as `file_id` in a file resource. The optional `mount_path` is omitted here, so the fixture lands at `/mnt/session/uploads/<file_id>`.

```ts
const file = await client.beta.files.upload({
  file: fs.createReadStream("fixture.csv"),
});
const session = await client.beta.sessions.create({
  agent: agent.id,
  environment_id: envId,
  resources: [{ type: "file", file_id: file.id }],
});
```

The test then asks the agent to count the fixture's rows and write the number to `/mnt/session/outputs/count.txt`, and it waits for `session.status_idle`.

*Collection step.*

```ts
const outputs = new Map<string, string>();
for await (const f of client.beta.files.list({
  scope_id: session.id,
  betas: ["managed-agents-2026-04-01"],
})) {
  if (!f.downloadable) continue;
  const resp = await client.beta.files.download(f.id);
  outputs.set(f.filename, await resp.text());
}
```

*Cases.*

1. **Output arrives.** `outputs` ends up with the agent's file, and its text matches the fixture's row count.
2. **Inputs are filtered.** The session's listing also holds mounted input files, so the test asserts on entries that pass the `downloadable` check and not on the raw number of entries.
3. **Indexing lag is tolerated.** Outputs may surface about 1-3 seconds after the idle event. When the first pass collects nothing, the test repeats the collection step once or twice and fails only after that.
4. **Metadata is logged.** On failure, print each entry's `id`, `filename` and `size_bytes`.